# Anatomy of a design system in Claude Desktop on 3P

A design system in Claude Desktop on third-party (3P) is a folder of plain files that holds a brand's colors, type, logos, and rules. Claude draws on it when it creates designs and slide decks. The feature needs Claude Desktop 5.11492.0 or later, with **Artifacts** on and with **Design**, **Slides**, or both on. Versions before 6.6395.0 require **Design** specifically.

`README.md` puts the brand into words: its voice, its look, and the rules that always apply. Claude reads the whole file every time, which is the reason to keep it short. It is also how Claude finds the other files, so it should give each file's path. The file may list skills for Claude to follow, but Claude may not always use them, so the most important rules go directly in `README.md`.

`tokens.json` records exact colors, text styles, spacing, and corner radius. Every value gets a name and a note on when to use it:

```json
{ "name": "brand", "value": "#0b5fff", "usage": "Main buttons." }
```

Anthropic's example file sets `"version": 1` and has four parts: `color` (`themes` and `tokens`), `type` (`fonts`, `families`, and `groups` of `styles`), `spacing`, and `radius`.

`tokens.css` restates those values as a stylesheet, for instance `--brand: #0b5fff;` under `:root`, and loads the fonts in designs. A change to `tokens.json` should be made here as well.

Three folders hold the rest. `fonts/` takes `.woff2`, `.woff`, `.ttf`, or `.otf` files whose license allows sharing. `assets/` takes logos, icons, and pictures, one folder per group, without design source files such as `.ai`, `.psd`, and `.tiff`. `components/` is optional and contains interface parts, such as buttons, as code.